**Q: My XL should cost more and I just restocked green. Do I have to redo the whole variation grid with Variations & Personalization for Etsy?**

You don't. The `change-option-prices` skill in the Variations & Personalization for Etsy plugin changes the price or stock of variations on an Etsy listing at three scopes: one option, one combination, or the whole grid of combinations. Raising the XL price and restocking green are each changes to a single option. Both match the cases the skill is meant for, which include a seller wanting a size to cost more, restocking a colour, or turning off an option that has sold out.